**Q: A profile or the federation variables: which one does the Anthropic SDK choose when both exist?**

It depends on how the profile was selected. The SDK checks five sources of Claude API credentials from the top down and stops at the first one that produces a credential:

1. Arguments passed to the client constructor
2. `ANTHROPIC_API_KEY` or `ANTHROPIC_AUTH_TOKEN`
3. A profile named explicitly with `ANTHROPIC_PROFILE`
4. The Workload Identity Federation environment variables, such as `ANTHROPIC_FEDERATION_RULE_ID` and `ANTHROPIC_IDENTITY_TOKEN_FILE`
5. The implicit active profile

Profiles therefore appear twice. One that you name through `ANTHROPIC_PROFILE` outranks the federation variables, while one that is merely active ranks below them. An API key or auth token in the environment beats both, and constructor arguments beat everything else.